Managing MCP tunnels shifted from the Admin API to the Claude API on June 22, 2026, while the feature was in research preview. Callers of the old path, `/v1/organizations/tunnels`, could keep using it during a migration window. Moving over meant using the `workspace:manage_tunnels` WIF scope, sending the header `anthropic-beta: mcp-tunnels-2026-06-22`, and directing requests to the Claude API endpoint `/v1/tunnels`.